A data manager at a contract research organization has been told that her team can now reach their clinical trial software vendor, Medidata, from inside Claude. Before she asks IT to add anything, she wants to know what it would actually do for them.

The item she is looking for is Medidata's MCP Connector for Claude, listed in the Claude marketplace under the description "Clinical trial software and site ranking tools." It gives Medidata users two tools. The first, Platform Help, answers questions from Medidata's platform documentation. The second, Predictive Site Ranking, lets Intelligent Trials customers predict which trial sites align with enrollment goals during protocol planning. Her team's documentation questions fall under Platform Help, while site ranking applies only if they are Intelligent Trials customers. The marketplace page offers an "Add to Claude" link.